**HTTP 410 while paging through Claude Enterprise token usage**

An HTTP 410 partway through paging the Claude API's legacy Claude Enterprise token usage report means the cursor expired after the data refreshed, and the fix is to begin again at the first page. In normal paging of `GET /v1/organizations/analytics/usage_report`, a client repeats the request with identical parameters and adds the previous response's cursor as `page`. The signal to continue is `"has_more": true`, and the cursor itself comes from `next_page`. Requests need a key with the `read:analytics` scope; for new integrations the recommended endpoint is `GET /v1/organizations/analytics/usage`.